**Our agent is expensive to run. Is there a Claude Cookbooks example on cutting spend that also tracks whether results hold up?**

There is. The Cost optimization recipe in the Claude Cookbooks (anthropics/claude-cookbooks on GitHub) is the notebook `cost_optimization/cost_optimization.ipynb`. It works through a cost optimization checklist on an agent and measures two things: pass rate and cost per task. The goal is to find the Pareto-optimal configuration, meaning one where neither measure can be improved without making the other worse. Because pass rate is measured alongside cost, the recipe weighs the agent's results together with its spending.